# Troubleshooting event delta previews in Claude Managed Agents

Event deltas are the `event_start` and `event_delta` events that preview output on a Claude Managed Agents stream (beta, header `managed-agents-2026-04-01`).

**No previews arrive.** Each connection has to ask for them with the `event_deltas[]` query parameter. Confirm that the connection being read includes it.

**Opening the stream returns 400.** Check the values. `agent.message` and `agent.thinking` are the only ones allowed, and more than 100 values in one request is also rejected with a 400.

**The request misbehaves when built in a shell.** The characters `[]` form a glob pattern. Wrap the URL in quotes, or write the brackets in percent-encoded form, as in `event_deltas%5B%5D=agent.message`.

**A subagent's previews are missing.** They are sent on the subagent's own thread stream. Open `GET /v1/sessions/{session_id}/threads/{thread_id}/stream` with the parameter. That endpoint and the session-level `GET /v1/sessions/{session_id}/events/stream` both accept it.

**`agent.thinking` starts but no text follows.** This is expected. A thinking preview consists only of an `event_start` telling the client that a thinking block has begun, and deltas are never sent for it. The buffered `agent.thinking` event that follows is a progress signal with no thinking content inside.

**A preview stays open forever.** The client is probably waiting for the buffered `agent.message`, the completed event that normally replaces the preview. When a turn errors or is interrupted, that event might never come. `span.model_request_end` arrives even then, so handle it by closing every preview that has not been reconciled. No further deltas will be sent for those previews.